Long category names read better when the bars run horizontally, and short x labels need no rotation at all. Tilting labels is reserved for the case where they would collide if left flat. This pair of axis-label defaults comes from the graphing skill of the claude-tag-data-viz plugin, published in the GitHub repository anthropics/claude-tag-plugins, where it guides how Claude lays out the charts it builds with the chartkit primitives.